**Lecture Notes: Three Answers to "Can This Skill Go Online?"**

Take one Agent Skill, a `SKILL.md` file with instructions and a bundled script, whose job is to fetch a public tide table from the web and format it for a harbor office. Whether the fetch works depends on the product surface that runs the Skill.

| Surface | Network access |
| --- | --- |
| Claude API | None |
| Claude Code | Full, equal to any other program on the user's computer |
| claude.ai | Full, partial or none, according to user or admin settings |

**Claude API.** The fetch is impossible. Skills here can neither call external APIs nor reach the internet, so a tide-table Skill for this surface has to work without that step.

**Claude Code.** The identical script has full network access. If other programs on the user's computer can reach the tide-table site, the Skill has the same reach.

**claude.ai.** The outcome is not fixed by the surface alone. Settings chosen by the user or an admin decide the level of connectivity, so the fetch might work for one harbor office and be blocked for another.

**Design consequence.** The exact runtime environment comes from the surface, and an author cannot assume that it carries over from one product to another. Decide first where the Skill will run, then plan around that surface's network rules and its package rules.

**Discussion prompt.** Which part of the tide-table Skill is unaffected by network access on all three surfaces? The formatting step is, because it operates on data that is already at hand.